`min_tokens_between_updates` tells `InstantCompactingChatSession`, from the Claude Cookbook's Python recipe "Session memory compaction", how many new tokens must accumulate before the session memory (the background summary of the conversation) is updated. Its default is 2000. The setting only comes into play after the initial memory has been created, as the early `return False` shows:

```python
def _should_update_memory(self) -> bool:
    if self.session_memory is None:
        return False
    tokens_since = self.current_context_window_tokens - self.tokens_at_last_update
    return tokens_since >= self.min_tokens_between_updates
```